**What each turn sends to the model in Claude Code**

Every turn in Claude Code sends the model three things:

1. The conversation so far, meaning every previous message in the session.
2. Project context, made up of `CLAUDE.md` and any files Claude has read.
3. The new prompt.

The first item grows fastest. After a long debugging session with twenty files read and fifteen diffs produced, all of that material travels with each later message. Both cost and context limits originate here.